**The Authenticated state in the Zoom Apps SDK**

Authenticated is the middle guest mode state in the Zoom Apps SDK, between Unauthenticated and Authorized. It applies to Zoom users who haven't authorized the app. According to the Zoom plugin's guest mode example in Anthropic's `knowledge-work-plugins` repository, `getUserContext`, the call that reports on the current user, returns that person's name and role in this state but no personal data. The app is restricted to read-only context for such a user.

```javascript
const user = await zoomSdk.getUserContext();
```